Five files is the most a single Slack message can hand to Claude; a sixth attachment and anything after it is ignored. Size caps apply per file and vary by type. An image can be about 3.75 MB, a PDF can be 5 MB, and a spreadsheet, code file, archive or document can be as large as 100 MB. These are the attachment limits of Claude Tag, the product that has Claude working in Slack.